The loop check applies when the cost of a Claude agent loop is estimated from code. An agent loop is a run of turns in which the model calls tools and receives their results. The check establishes how many turns deep the loop goes and whether bulky tool results accumulate from one turn to the next. It is part of the code-based cost profile of a Claude API application.